A plant's exports can cover more production days than the one requested, and the morning-plant-pulse skill in Anthropic's Claude for Manufacturing plugin produces a record for each of them. The requested day is marked `backfilled: false`, while the other days make up the first-run back-fill. Keys join the site and the date as `<site>_<YYYY-MM-DD>`, and each record fills every field defined in `shared/contracts/pulse-day-record.md`. The compute engine `pulse_compute.py` writes all of these records to `day_records.json`.